Failures from the Claude API's code execution tool are found by elimination in Go. A bash result block has one non-error type, `"bash_code_execution_result"`. A `CodeExecutionToolResultBlock` has two, `"code_execution_result"` and `"encrypted_code_execution_result"`, so an encrypted result is not treated as an error. Any other `b.Content.Type` falls to the `else` or `default` branch, where the Anthropic Go SDK supplies `b.Content.ErrorCode`.

```go
// b is an anthropic.CodeExecutionToolResultBlock
switch b.Content.Type {
case "code_execution_result", "encrypted_code_execution_result":
    fmt.Println("exit:", b.Content.ReturnCode)
default:
    fmt.Println("error:", b.Content.ErrorCode)
}
```